**Basis of the validation rules in instrument-data-to-allotrope**

The `instrument-data-to-allotrope` skill in Anthropic's bio-research plugin bases its validation rules on the Allotrope ASM (Allotrope Simple Model) specification of December 2024, found at https://gitlab.com/allotrope-public/asm. The rules were last updated on 2026-01-07. Validation is soft: unknown techniques, units or sample roles generate warnings rather than errors, which allows for forward compatibility. Such values are flagged for manual verification, unless `--strict` mode is used, in which case warnings are treated as errors.